**`repl_` and `toolu_cc_` prefixes in OpenTelemetry events**

`repl_` and `toolu_cc_` are the prefixes on `tool_use_id` values that mark tool calls made from code in Code Mode, Claude Code's experimental feature where Claude writes JavaScript to call tools. If you collect OpenTelemetry events, these calls reach your backend as `tool_decision` and `tool_result` events under each tool's usual name, such as `Bash`. Filter on the two prefixes to find them. The `REPL` tool, which runs the code, has its own events that carry neither prefix. Using Code Mode with OpenTelemetry events and metrics on requires v2.1.329 or later.